**Briefing: legal boundaries and confidentiality in the estate and tax brief**

*Subject.* The `estate-and-tax-brief` skill belongs to Claude for Financial Advisors, an Anthropic plugin for Claude Cowork that is published as a reference implementation and is not actively maintained. The skill compares what a household's estate documents intend with what its accounts show.

*Position on legal matters.* Legal advice and legal conclusions fall outside the skill. Its output is a list of discrepancies for the advisor to evaluate, together with the household's estate attorney where that is appropriate. Claude is instructed never to say that a mismatch is legally deficient and never to recommend a specific fix.

*What is offered in place of a fix.* For any flagged mismatch, the skill has Claude recommend that the advisor bring in the estate attorney before advising the client on next steps. That sentence appears on each flag, whether its tier is High, Medium or Low.

*Documents.* Trust language, beneficiary forms and other estate documents are never to be drafted or amended by the skill.

*Where the findings appear.* The chat response leads with the brief's Executive Summary. The comparison table and the flags remain in the markdown file.

*Confidential data.* Estate, beneficiary and meeting-note data is treated as confidential, and the brief includes only what this review needs. The rule extends to follow-up tasks written to the CRM: each one carries only what the follow-up requires, and a sensitive detail such as a health matter is referred to by its category.